`tool_use` is the block type that holds Claude's request to call a tool on the Claude API. It sits in an `assistant` message beside the content that Claude generated, such as a sentence of explanation. A message's content is an array, and it can hold `text`, `image`, `tool_use` and `tool_result` blocks. This assistant message combines two of those types:

```json
{
  "role": "assistant",
  "content": [
    { "type": "text", "text": "I'll check the current weather in San Francisco for you." },
    {
      "type": "tool_use",
      "id": "toolu_01A09q90qw90lq917835lq9",
      "name": "get_weather",
      "input": { "location": "San Francisco, CA", "unit": "celsius" }
    }
  ]
}
```